Lucía writes the scripts that fetch code, start machines and clean up for her team's Claude Code self-hosted runners. She tags log files with a session identifier, and she keeps a small fallback in each script because she was never sure which of two variable names would be present.

Claude Code 2.1.328 (November 19, 2026) removed that doubt. It changed the self-hosted runner so that both variables are set:

```
CLAUDE_RUNNER_SESSION_UUID
CLAUDE_CODE_REMOTE_SESSION_UUID
```

They are set for the session itself and for its `checkout`, `post-session` and `spawn-runner` hooks. On 2.1.328 or later, Lucía can pick one of the two names, read it in all three hooks and inside the session, and drop the code that checks which one exists.